A behavioral health researcher suspects that people hold back embarrassing questions about their weight when a person is listening, and she is looking for evidence from real programs. Wondr Health saw this twice. First, its existing Zendesk bot showed participants asking questions anonymously that they wouldn't ask a human. Later, during testing of Wonda, Wondr's AI coach built on Claude, evaluators told Wonda things they wouldn't tell a human coach. The second observation came from evaluators, not yet from enrolled participants. The Wondr Health case study argues that an AI coach trusted enough to surface such questions, and able to answer them accurately and safely, points to support participants weren't getting before. It also describes those questions as a new input into Wondr's care model.